`onFailure: "block"` is a setting for hook callbacks in the Agent SDK, added in Claude Code 2.1.317. It decides what happens to an action when the callback hooked to it fails. With this value set, the failure blocks the action instead of letting it run.

```
onFailure: "block"
```